An engineering manager, Ingrid, wants everyone in her team's Slack channel to start from the same Claude model, while letting an individual pick a different one for a particular piece of work. Her developers are used to typing `/model` in Claude Code in their terminals and ask her where that choice lives now.

Claude Tag, Anthropic's Slack app, splits it into two levels. An admin sets a default model per channel, so Ingrid asks the admin to set the team's preferred model for that channel. A user can then switch models within a thread, which covers the developer who wants something different for one task. The model choice on a developer's own machine has no effect, because a Claude Tag session runs in a sandbox that can't read that machine.